The List Models endpoint (`models/list`) belongs to the Models API on Claude Platform and describes every available Claude model in a form that code can read. Each model in its response carries `max_input_tokens` and `max_tokens`, which give token limits, and a `line` field, which names the model line, such as `opus`. A `capabilities` object on the same entry reports which features the model supports, including certain thinking settings, the web search and code execution tools, and async tools.